**Getting the transformed schema back instead of sending it**

Sometimes a Python developer wants to see or modify a schema before it reaches the Claude API for structured outputs, the feature that makes Claude's response follow a JSON schema. `client.messages.parse()` sends the schema, so it doesn't fit that step. The function that returns the transformed schema to the caller is `transform_schema()` in the `anthropic` package, and a Pydantic model is as acceptable an input as a plain JSON schema.